**Getting a token before opening a Zoom WebSocket**

Connecting to Zoom over a WebSocket requires an access token from a Server-to-Server OAuth app. Join the Client ID and Client Secret with a colon, base64-encode the result, and send it in an `Authorization: Basic` header:

```javascript
const credentials = Buffer.from(`${CLIENT_ID}:${CLIENT_SECRET}`).toString('base64');
```

The request body uses `application/x-www-form-urlencoded` and carries `grant_type` set to `account_credentials` along with `account_id`. The token comes back in the `access_token` field of the response. As shown in the `setup-zoom-websockets` skill of the Zoom plugin for Claude, the request is a POST to `https://zoom.us/oauth/token`.